Reps who want Claude to handle call preparation, call summaries, pipeline reviews, and forecasts don't have to write the instructions for each task from scratch. Ready-made skills (saved instructions, one set per task) for those four jobs come with the Sales plugin. If a team runs these tasks its own way, it can customize the plugin to make the skills match its process.